# Postmortem: a cURL script left bare project IDs in the November report

**What happened.** A shell script built a November 2026 spend sheet for a Claude Enterprise organization from the Usage and Cost Analytics API, grouped by claude.ai project (a beta grouping that needs access to project tags). Such reports list projects by ID only, so the script called the Claude Enterprise Analytics API for names. Many lines still showed raw IDs.

**Finding 1: only one endpoint was called.** The script sent every lookup to Get Chat Project Usage, which serves IDs starting with `claude_proj_`. IDs starting with `chan_`, from the new projects experience, need Get Project Usage. The same Analytics API key works for both, so no new credential was required.

**Finding 2: only the first page was read.** Get Chat Project Usage and Get Project Usage both return paged results. The corrected loop resends each request with `page` set to `next_page` and ends when `next_page` is `null`. This stop condition differs from the one the script already used for the cost report, where cURL callers continue until `has_more` is `false`.

**Finding 3: the range stopped a day early.** The script sent `ending_date=2026-11-30`. That parameter is exclusive, so November 30 was outside the range. The full month is:

```
starting_date=2026-11-01
ending_date=2026-12-01
```

**Changes made.** The script now routes each ID by prefix, loops over all pages and uses the first day of the next month as its end date. It prints the ID when a name is absent, because either endpoint can leave a project without a name. The team also noted that the SDK or the `ant` CLI can take over the paging.